**Q: I've only logged the complainant's interview so far. I assume Claude will still draft the memo in the claude-for-legal employment plugin if I ask?**

That isn't what it is told to do. Before a first draft, the internal-investigation skill in Anthropic's employment-legal plugin instructs Claude to read the full investigation log and hold off on drafting until three conditions are complete, warning the attorney if they are not. Every open issue needs at least one log entry. Entries must be present for both the complainant and the respondent. The sources checklist, which tracks what evidence has been gathered, must have been reviewed, with any high-priority open items flagged. With no respondent entry in your log, the skill calls for a warning rather than a draft.